A procurement director at a retail chain knows that her board will ask, a few months from now, whether Claude became more expensive after the switch to unified Claude. She has no "before" figure written down and considers asking each department to estimate one.

Estimates aren't needed. A Claude Enterprise account already holds usage and spend data from how members work with Claude today. An admin can use that data to set a baseline before the move to unified Claude, which combines chat and Claude Cowork, and then track how spend changes against it. The data can be viewed in Analytics and on the Usage page in Organization settings, or brought into the organization's own tools. The director can ask an Owner or the Primary Owner, the roles with access to all analytics in an organization on usage-based billing, to record the baseline now.